**The hint at the end of "is not a recognized model id"**

Claude Code closes its "is not a recognized model id" error with a hint naming the closest matching alias or model ID. If an app sends the display name `Sonnet 5`, the message repeats it without the space and suggests the ID:

```text
Model "Sonnet5" is not a recognized model id. Did you mean 'claude-sonnet-5'?
```

With no close match, the hint becomes `Run /model to see available models.` A session that the Desktop app starts for you uses a different no-match hint: `Switch to a different model.`